**Q: I thought `mcp_servers` was the one way to hook Claude up to MCP. My server runs locally on my laptop and I also want its prompts. Do I still use that?**

For your case, use the Anthropic Python SDK's MCP helpers instead. There are two routes to Model Context Protocol (MCP) servers.

The Claude API's `mcp_servers` parameter lets Claude connect directly to remote MCP servers. It fits when the servers are accessible via URL and you only need tool support.

The SDK's helpers in `anthropic.lib.tools.mcp` convert MCP types to Anthropic API types. Choose them when you need local MCP servers, prompts, resources, or more control over the MCP connection. A local server and prompts both point to the helpers, which require `pip install anthropic[mcp]` and Python 3.10+.